**A coworker says that if we strip the beta header, Claude Fable 5.2 stops caring that we rewrite old messages. True?**

Your coworker is mistaken. Tests on the Claude API on 2026-11-25 sent Claude Fable 5.2 a conversation whose content had been edited ahead of a replayed thinking block. With `prefix_mismatch_behavior` unset, the request returned a 400, and it did so both with the beta header and without it. The other two settings behaved as follows:

- `"error"` returned a 400.
- `"drop_block"` dropped the affected thinking with the reason `prefix_binding_mismatch`.

Removing the header therefore didn't switch off the prefix check, which is the API's test that the earlier conversation is unchanged. Among the configurations tested, only `"drop_block"` let the edited history through.